An organization may want misuse detection to keep running on its Claude traffic while its own people, not Anthropic's, handle the results. In that arrangement, automated systems scan across many requests using data held in the organization's cloud account, and no person sees content at that automated step. Anthropic Human Review stays off at all times. Eligible organizations get this through Enterprise Frontier Safeguards (EFS), which is in beta.